Test runs of a property-research tool keep eating the capacity that production needs, both in live searches and in daily token use. Claude's Rate Limits API, part of the Admin API, caps the test workspace through `POST /v1/organizations/workspaces/{workspace_id}/rate_limits/{rate_limit_id}`, one rate limit group per request. The group's `group.type` decides which limiter types (kinds of cap) can be set.

For searches, the `web_search` group takes `tool_uses_per_second` and nothing else. For daily tokens, a `model_group` takes `tokens_per_day`, and it also accepts `tokens_per_minute`, `requests_per_minute`, `input_tokens_per_minute`, `input_tokens_per_minute_cache_aware`, and `output_tokens_per_minute`. A `batch` group is limited to `requests_per_minute`. The request body for the search cap is:

```json
{"limits": [{"type": "tool_uses_per_second", "value": 2}]}
```

The call needs Admin API credentials and isn't available on Claude Platform on AWS.